# Decision guide: Opus 5.5, Sonnet 5.5 or Haiku 5.5 for a latency-sensitive agent

A setting on the Claude API is a model plus an effort level, which governs how many tokens go to thinking, text and tool calls. These results come from the Claude Cookbook latency eval published November 2, 2026, on a claim-deciding agent with adaptive thinking. The p50 is the median task time and p90 the 90th percentile.

| Setting | Correct | p50 | p90 | $ / task |
|---|---|---|---|---|
| Opus 5.5, medium (baseline) | 98.4% | 6.2s | 11.8s | $0.0377 |
| Sonnet 5.5, high | 97.5% | 4.0s | 8.7s | $0.0201 |
| Sonnet 5.5, medium | 94.4% | 3.5s | 8.1s | $0.0184 |
| Haiku 5.5, medium | 96.0% | 4.0s | 12.2s | $0.0023 |
| Haiku 5.5, low | 90.4% | 3.6s | 9.8s | $0.0020 |

**Is cost the main concern?** Cost was the one column that tracked model size. At medium effort it fell about 2x on Sonnet 5.5 and about 16x on Haiku 5.5. Accuracy and latency showed no such steady slope.

**Is median time the main concern?** At medium, Sonnet 5.5 took 2.7 seconds off the baseline's p50 and Haiku 5.5 took 2.2. The price was accuracy, down 3.9 points and 2.4 points respectively. Sonnet 5.5 came out ahead of Haiku 5.5 because it wrote far fewer output tokens.

**Must accuracy stay near the baseline?** Sonnet 5.5 at high reached 97.5% and beat the baseline at both p50 and p90. Haiku 5.5 at low fell to 90.4%.

**How much reasoning does the job need?** For speed, move a job to a smaller model only if it needs little. Compare the candidate settings on your own eval instead of ranking them by size or sticker price.